**Am I correct that each skill in the plugin-dev toolkit keeps its main document short and puts the depth somewhere else?**

Yes. Every skill in plugin-dev, Anthropic's toolkit for developing Claude Code plugins, follows progressive disclosure, which here means four layers of material: lean core documentation, detailed references, working examples and utility scripts. The hook-development skill shows the pattern well. Its core `SKILL.md` is 1,619 words, and alongside it sit three reference docs (patterns, migration, advanced techniques), three example hook scripts and three utility scripts.